# Troubleshooting: a Claude Team plan bill that doesn't match expectations

### The amount charged is higher than the "Projected total"

The "Projected total" on an organization's Billing page is a pre-tax figure. Where taxes apply, they come on top of it, so compare the projection with the bill's amount before tax.

### The bill includes charges beyond the cost of seats

Find out whether usage credits are enabled for the organization. Usage credits relate to usage that goes past the limits of a seat, and when they are turned on, a Team plan bill may contain charges for that extra usage alongside the seat charges.

### A member was removed, and no refund appeared

This is expected behavior. Taking someone off a Team plan does not generate an immediate refund or credit. What the organization gets is an open seat, which it can assign to a different member. The outcome is the same for a removal in the middle of a monthly billing cycle and for one made during the subscription year of an annual plan.

### The per-seat price differs from a published example

Figures such as $25 for a Standard seat on a monthly plan are US customer prices, quoted without applicable taxes. An organization elsewhere may see a different price, a different currency and different tax handling, since all three vary by region. To confirm what currently applies in a given location, visit claude.ai/upgrade.